**Walkthrough: compacting a research agent partway through a report**

Picture an agent on Claude Opus 5.5 that drafts a market report through the Messages API. Its history holds an uploaded document, several fetched URLs, a mid-conversation `role: "system"` message saying "Write all figures in euros," and results from async tools. It also uses a task budget. The developer adds on-demand compaction (beta header `compact-2026-09-04`), which swaps that history for one signed summary block:

```json
{
  "compaction": {"type": "summarize"}
}
```

*Attempt one returns a 400 error.* The request still includes `output_config.task_budget.remaining`. That value is rejected alongside `compaction`, and also on every request that later carries the block, so the developer stops sending it.

*Attempt two also returns a 400 error.* An earlier async search left a `tool_result` block with `status: "running"` in `messages`. The search ended minutes ago, but completion doesn't lift the restriction. A request that sets `compaction` is refused for as long as that block remains in `messages`.

*Once the history holds no such block, the summary arrives.* Two repairs follow. The document and the fetched URLs sat inside the summarized messages, so they are gone, as images and `container_upload` blocks would be. The developer uploads the document again and restates the page content that the next chapter needs.

The currency rule was summarized too and no longer applies as an instruction. The developer sends the next new `user` turn, follows it immediately with a `role: "system"` message repeating the rule, and keeps that message in the history afterward.